With eager input streaming, which Claude Platform documents under the name fine-grained tool streaming, a Claude API application can display a long tool input before the model has finished writing it. The feature applies to user-defined tools. It comes with a warning: the input can arrive as invalid JSON. The application must therefore deal with a malformed input before it runs the tool, and it should limit anything shown early to actions that can be undone.